"We'll try it and tidy up later" is how the developer of a ski resort's internal lift-maintenance log assistant usually configures new services. With Anthropic's safeguards setup, that habit can leave him with settings he is unable to reverse.

Enterprise Frontier Safeguards (EFS), in beta on Claude Platform on AWS, should be planned before setup begins, because some choices can't be undone. Two stand out. A customer-managed key, the company's own encryption key, is permanent once attached to a workspace. The workspace's **AWS region** also can't be changed later. So before creating the new workspace, he settles its region (Anthropic recommends `us-east-2` to avoid network transfer costs but doesn't require it) and decides whether he wants the key at all, since it is optional.